Structured outputs streaming differs by model generation on Claude Platform. With Claude Mythos Preview and every model at version 5.5 or lower, such as Claude Haiku 5.5, the schema-constrained output streams in smaller pieces than it does on later models. Structured outputs are responses that Claude writes to match a JSON schema, and streaming delivers a response bit by bit as it is produced.